**Q: I assumed `ANTHROPIC_LOG=debug` only adds harmless technical detail. Can I paste my Anthropic Python SDK debug output into a public forum thread?**

Don't. `ANTHROPIC_LOG` is the environment variable that turns on logging in the Anthropic Python SDK, and its `debug` level records more than request lines. At `debug`, the SDK also logs request bodies, which means the prompts you send to Claude show up in the output. Debug logs can include credentials too, so they must be kept private.

The other available level is `info`, where the SDK logs a line for each request:

```bash
export ANTHROPIC_LOG=info
```

Request bodies are what `debug` adds on top of that per-request logging.